A retired teacher has handed a folder of account statements to a financial advisor, and the advisor wants to send her a short, warm note so she knows the paperwork arrived and what comes next. The prospect-intake skill in Anthropic's Claude for Financial Advisors plugin, which runs in Claude Cowork, produces that note as its third output, C, the What-to-Expect Memo. It is brief, friendly and written for the prospect, and its skeleton is the template `templates/what-to-expect-template.md`. The memo has three sections. What We Received lists the files and accounts reviewed. What Happens Next says that the full proposal is now being prepared from this intake. Who You'll Hear From, and When gives the next point of contact and the timeline, which come from the advisor. The note is meant to keep the prospect engaged while the firm's analysts build the proposal.